**Q: I keep hearing about "Sidekick" in ClassDojo. Is that a tutoring bot for students?**

No, Sidekick is aimed at teachers. It is ClassDojo's AI teaching assistant, powered by Claude, and according to Anthropic's ClassDojo case study every teacher gets one. Sidekick helps with three kinds of work: planning lessons, creating activities, and developing interventions for individual students. The case study describes it as eliminating hours of administrative work. Students come into the picture as the people those lessons and interventions are designed for, while the teacher is the one using the assistant.